**Timeline: the later Idea stage in Anthropic's Founder's Playbook**

Anthropic's Founder's Playbook, a guide to building an AI-native startup, calls the validation period before building the Idea stage. The checkpoints below run from the first outreach replies to the start of the following stage. Claude Cowork is the Claude workspace for research and finished documents, and Claude Code is the agentic coding environment.

**As replies come in.** The playbook says Claude Cowork connects via MCP to Gmail and Google Calendar, where it manages the thread, deals with scheduling requests and books customer interviews. It updates the founder's tracking sheet whenever a step completes.

**On a defined cadence.** Cowork generates follow-up drafts. The playbook's example is a day-seven follow-up for contacts who haven't responded.

**After each interview.** The founder gives Claude the notes and asks it to identify three things: what confirmed the hypothesis, what challenged it, and what was genuinely surprising.

**When a solution concept exists.** Claude is asked to name the three assumptions the design relies on most. For each, the founder asks what would have to be true for it to hold, and what follows if any one of them doesn't.

**At the prototype test.** The founder defines the single core interaction the solution depends on and directs Claude Code to build only that. Five people from the validated target profile try it, and those five conversations determine whether the founder keeps building or goes back to the drawing board.

**After the Idea stage.** The MVP stage begins. "What exactly should we build first?" replaces "Is this worth building?" as the guiding question, and in the playbook's words AI's primary role changes from "research partner" to "construction crew."